Two parts on the same request have history at the plant. One has a written process plan for the revision being quoted; the other has only the hours booked on finished jobs. The estimator wonders how the best and worst cases will be worked out for each.

In the Claude for Manufacturing plugin, the quote-build skill sets ranges by rung of its hours ladder. The first part sits at rung 1, routing: the routing standard is the expected value, and low and high come from recorded actuals for the same operation where they exist. If none exist, the range is a single point, printed as "no spread available".

The second part sits at rung 2, closed-job actuals. There the median of the recorded work orders is the expected value, and the lowest and highest work orders become the low and high.